A hobbyist developer on Claude Pro made an artifact in Claude Code that connects to an outside weather website. She wants to post a public link for her sailing club, but she can't set it to "Anyone with the link."

Two kinds of Claude artifacts can't use that sharing option. The first is artifacts that connect to other websites, which covers hers. The second is artifacts with an uploaded file that's still being checked or that didn't pass the check.

Inviting club members by email, a beta feature on Pro, Max, Ultra, Team, and Enterprise plans, doesn't get around the restriction. The same two kinds of artifacts can't be shared by email invitation either, and the "Share" menu says so when this applies.